**How to send an image to Claude with the Python SDK**

Claude reads images as well as text in Messages API requests. An image goes into the `content` array of a `user` message as a block of type `image`, and its `source` object says where the picture comes from. Two source types are supported, `base64` and `url`. The supported media types are `image/jpeg`, `image/png`, `image/gif`, and `image/webp`.

To embed the bytes in the request, encode them and decode the result to a string, then supply `type`, `media_type`, and `data`:

```python
import anthropic
import base64

with open("vision-example.jpg", "rb") as f:
    image_data = base64.standard_b64encode(f.read()).decode("utf-8")

message = anthropic.Anthropic().messages.create(
    model="claude-opus-5-6",
    max_tokens=1024,
    messages=[
        {
            "role": "user",
            "content": [
                {
                    "type": "image",
                    "source": {
                        "type": "base64",
                        "media_type": "image/jpeg",
                        "data": image_data,
                    },
                },
                {"type": "text", "text": "What is in the above image?"},
            ],
        }
    ],
)
print(next(block.text for block in message.content if block.type == "text"))
```

To point at a hosted image, replace the image block with one that holds a URL:

```python
{
    "type": "image",
    "source": {
        "type": "url",
        "url": "https://platform.claude.com/docs/images/vision-example.jpg",
    },
}
```

The rest of the request stays the same, with the `text` block carrying the question alongside the image.

The last line of the first example searches `message.content` for the block whose `type` is `text`. Claude Opus 5.6 always has thinking on, and a `text` block can follow a `thinking` block, so the answer may not be the first element.